**Q: My assumption is that once the skill docs for an analytics agent test well at launch, they can mostly be left alone. Did Anthropic find that?**

No, it found the opposite. In its June 3, 2026 article "How Anthropic enables self-service data analytics with Claude," Anthropic's data team reported that its analytics agent's offline accuracy drifted from ~95% at launch to ~65% over a month, before the team began treating skill maintenance as an engineering problem. A skill in Claude Code is a folder of markdown that the agent reads on demand. The team's explanation for the drop is that skill docs describe a data model that changes daily, so without active maintenance they are wrong within weeks.